A status indicator that never changes after a message is sent may be waiting for an event that has already passed. In Claude Managed Agents (beta), a newly opened stream does not report the session's current state or repeat earlier events, so a client that sent its message before connecting cannot see on that stream what happened in between. Listing the session's events (`GET /v1/sessions/{id}/events`) recovers it, and opening the stream first prevents the gap. Among the events lost this way are fast status transitions.